Alex Mullans, a product manager at Figma, said in Anthropic's case study that "the traditional handoff between design and development creates friction." He described a back-and-forth in which the developer returns with what was built and it doesn't match the original vision. The case study presents Figma's collaborative platform as bringing design and development closer together, so that craft and quality are maintained throughout the entire process.